**The origin line and the signature on an Access Transparency checkpoint**

The origin line inside a signed checkpoint is what binds that checkpoint to one organization in the Compliance API's Access Transparency transparency log (beta). The signature proves something different: when it is valid and made by a key among Anthropic's published key fingerprints, it shows that the checkpoint came from Anthropic's transparency log service. A verifier therefore compares the origin line with an origin it derives itself, `axt.anthropic.com/<organization UUID>`, using the UUID from the Organization page in the Claude Console.